**I read that Sealed Safety Data can land in Anthropic-managed storage while a new bucket is kicking in. Our existing workspace is on Legacy ZDR. Does that apply to it too?**

On Claude Platform, your case is an exception. In general, when a workspace starts using customer-owned storage under Enterprise Frontier Safeguards (EFS, in beta), its Sealed Safety Data might go to Anthropic-managed storage until the change takes effect.

An existing workspace on Legacy Zero Data Retention (ZDR) that gets its first bucket is treated differently. Until the change takes effect, Anthropic retains no more of that workspace's data than it did on Legacy ZDR. The exception is stated for Claude Platform, and it covers the workspace's first bucket.